Microsoft Foundry identifies Claude Haiku 4.5 as `claude-haiku-4-5`, with nothing after the version number. The two Claude Models on Google Cloud offerings both append the snapshot marker `20251001`, but join it differently:

```
Microsoft Foundry:                 claude-haiku-4-5
Google Cloud (Google managed):     claude-haiku-4-5@20251001
Google Cloud (Anthropic managed):  claude-haiku-4-5-20251001
```

The Anthropic managed string is identical to the model ID that Claude Haiku 4.5 has on the Claude API.